**Q: My datasets are huge and slow to load. Will Claude Science reload them for every follow-up question? And what happens if I go to lunch mid-chat?**

While Claude works, your data stays loaded from one step to the next. You can build on earlier results or try a new idea without waiting for large files to load again.

A break is different. When a chat is idle, data loaded in memory may be cleared. If that happens, Claude can load it again.

Where the code runs also matters. Claude Science runs code in Anthropic's cloud by default, and data stays loaded longer when the code runs on your own computer.